Holding a prompt cache entry through pauses can be done two ways on the Claude API: refresh a 5-minute entry with `max_tokens: 1` keep-alive requests, or write a longer-lived entry. Refreshing gained little on Claude Opus 5 and Claude Sonnet 5 in Anthropic's triage measurement. Opus 5 saw no measurable change at 5% or 10% of turns paused. Sonnet 5 saved 7.7% at 5% and roughly nothing at 10%. With every turn preceded by 6 minutes or more of waiting, refreshing was costlier on both. The setting for these two models is the 1-hour cache duration.